**Q: I figured an Agent Skill has to delete every trace of a retired API version. But people still ask about v1. Any middle ground?**

You don't have to erase it. Split the material in two: today's approach goes under "Current method," and legacy material goes under "Old patterns," for example folded into a `<details>` block whose summary names the deprecated version. The Skill keeps its historical context while the main content stays uncluttered.

```markdown
## Current method

Use the v2 API endpoint: `api.example.com/v2/messages`

## Old patterns

<details>
<summary>Legacy v1 API (deprecated 2025-08)</summary>

The v1 API used: `api.example.com/v1/messages`

This endpoint is no longer supported.
</details>
```